**The case for continuous security review**

"Organizations must operate continuous cyber security reviews and defenses to keep pace." The reasoning behind that statement is a research finding that frontier models are able to execute the full cyber kill chain autonomously. The research is Booz Allen's, and the speaker, quoted by Anthropic in an October 2026 article about how Comcast and Booz Allen use Claude Mythos, is Brad Medairy, Booz Allen's President of National Cybersecurity.